The `order` query parameter takes `asc` or `desc` and sets the sort direction of results from a Claude API list endpoint. It applies only to list endpoints that support sorting. It is also tied to pagination: a `page` cursor, the opaque value that fetches an adjacent page, is valid only with the `order` it was created with. A cursor from an `order=desc` request therefore has to be sent with `order=desc` again.